**I already save checkpoints. Is there any point in also storing the Access Transparency events I export from the Activity Feed?**

Yes, for two reasons. First, the exports can be fed straight to `axt-verify events FILE`. At any later date, that command proves your copies remain committed in the transparency log (beta) under its current checkpoint, the latest signed commitment to the log's contents.

Second, `events FILE` never goes back to the feed, and `axt-verify run` re-reads only a recent window, 7 days by default. To spot an older event that was removed from or rewritten on the feed, you re-export the same range and compare it with something. Your retained export is that reference.